**I pass my own `x-api-key` header in the Anthropic Rust SDK and expected my profile's base URL to still apply. It doesn't. Why?**

Supplying that header turns off the credential search, and the base URL of a profile is then not used either. The Anthropic Rust SDK skips the search when any of these headers is set:

- `authorization`
- `api-key`
- `x-api-key`

The rule holds whether the header is set with the builder's `default_header` method or in the `ANTHROPIC_CUSTOM_HEADERS` environment variable. The skipped search is the one that covers the profile named by `ANTHROPIC_PROFILE`, a workload identity and the active profile. For it to run, remove the header from both places, set no credential on the builder, and leave `ANTHROPIC_API_KEY` and `ANTHROPIC_AUTH_TOKEN` unset.